**Does `rename_session()` rewrite the whole transcript? I'm worried about large files and about users renaming the same chat over and over.**

It doesn't rewrite anything. In the Claude Agent SDK for Python (v0.1.51 and later), `rename_session()` adds a title entry to the end of the session's JSONL transcript, the file where the SDK stores the conversation. Appending makes a rename cheap and idempotent. If you call it twice on one session, the newer title simply wins.

```python
from claude_agent_sdk import rename_session

# DEMO_DIR is the project directory
rename_session(session_id, "Worktree CLI naming brainstorm", directory=DEMO_DIR)
rename_session(session_id, "Haiku corner", directory=DEMO_DIR)
```

After these two calls, `list_sessions()` reports `custom_title` as `"Haiku corner"` on its next read.